**Q: Magnific Agent blind eval scores with Claude? And did the lead hold up later?**

In the first round of Magnific's blind human evaluations, the Claude-powered Magnific Agent scored 88.9 out of 100. That was 22.6 points above the 66.3 of Magnific's previous setup, and ahead of other creative agents on the market at 76.7. The lead held in the latest round reported in Anthropic's case study, though it narrowed: a stricter panel gave the Claude-powered agent 83.7, against 81.9 and 77.1. These figures come from Magnific's own process, in which human evaluators score a fixed set of creative tasks blind and compare Magnific's agent on different models with other market agents.